When a nonprofit wants volunteer documents it can put to use right away, it can say so in its prompt to Claude: ask for enough detail to avoid extensive revision, clear formatting, and a tone that is warm yet professional. Concrete program facts belong in the request too. In the example prompt from Claude Academy's "Create a volunteer management system", those facts are 200 students across 3 schools, volunteers from college age to retirement giving mostly 2-4 hours weekly, background checks for every role, and role-specific training.